Ten minutes before class, a classroom aide is asked to run off twenty-five copies of a short math check. He has not read it and worries that an answer or a note meant for the teacher is hiding somewhere on the page.

If the check came from the `k12-check-for-understanding` skill in Anthropic's anthropics/k12-teacher-skills repository, the file he needs is the student file, named `cfu_[topic-slug]_student.html`. The skill specifies that this file is printable and can be distributed as-is. It holds the item prompts, the answer choices (or response space when an item is constructed-response, with students writing an answer instead of picking one), and a name/date line, and nothing else.

The skill rules out four things by name: a meta block, a correct-answer marker, a source label and next-step language. The meta block and the correct answers belong in a separate teacher file.